**Data controls API: what it sets on a user profile**

The beta data controls API is how a platform attaches an end customer's own encryption key and Cloud Storage bucket to that customer's user profile. It is used with Enterprise Frontier Safeguards (EFS), also in beta, on Claude Models on Google Cloud (Google managed). The platform should get the full steps from its Anthropic account team before starting. Safety Cases for that customer, raised when automated review finds possible misuse, are delivered to the customer's bucket.